ngrok and similar tunnel services, known as reverse-tunnel hosts, can't serve as an Inference hooks endpoint. Anthropic's network policy blocks them, so they are not supported. Inference hooks are a Claude Enterprise-only feature in which Anthropic calls your AI security server for allow or deny verdicts, and that server belongs on a domain you control. A TLS-terminating reverse proxy on your own host is one way to give it a public `https://` URL.